**Q: With thinking turned on, does the time Claude spends reasoning count against time to first output, or is it excluded?**

It counts. Time to first output (TTFT) for a Claude API request keeps running for as long as the model is thinking, and it stops only when the first text or the first tool call appears after that thinking. A response that opens with a long stretch of thinking therefore has a long TTFT. You may also see this metric called time to first visible output, which is the same measurement under a more descriptive name. It is the metric to choose when someone is watching the response stream.